**I found `claudeInChromeDefaultEnabled` in my `~/.claude.json`, but I never typed it in. Where did it come from, and how can I change it without editing JSON?**

Claude Code wrote it in response to a choice you made. The key gets set when you turn Chrome on by default from the `/chrome` command, and also when you answer the "Claude in Chrome extension detected" dialog.

To change it, open `/config` and look for **Claude in Chrome enabled by default**. A value of `true` starts interactive CLI sessions with Chrome integration on. A value of `false` starts them with it off and stops Claude Code from offering to set it up.